To change models in Claude Code while keeping a typed prompt, use `Alt+P` on Windows or Linux and `Option+P` on macOS. Raising or lowering the current session's effort level by one step is done with `Shift+Up` or `Shift+Down`, or with `Ctrl+X` and then `=` or `-`. Fast mode turns on and off with `Alt+O` (`Option+O` on macOS). Extended thinking has its toggle at `Alt+T` (`Option+T` on macOS), but models such as Opus 5.5 keep thinking on regardless.